**Why did Claude stop reviewing and verifying its work by itself?**

*Claude Code used to kick off a code review or a verify step without my asking, and I'd come to count on it. Lately it doesn't. Did I break a setting?*

You didn't break anything; the behavior was changed in a release. Claude Code 2.1.215 (July 19, 2026) stopped Claude from running the `/verify` and `/code-review` skills on its own. Neither skill was removed. After that change, you invoke them yourself whenever you want them, by typing one of these commands in the session:

```
/verify
/code-review
```

If your routine assumed Claude would start those checks unprompted, add the command you need as an explicit step.